**I've been using Claude Code for a while and want more say over long sessions. Can I pick how long the prompt cache lasts, and can I stop the summary it prepares ahead of time?**

Two settings handle these. `promptCacheTtl` chooses the prompt cache lifetime for the main conversation. `precomputeCompactionEnabled` is the key that can stop Claude Code from writing the compaction summary in the background before your context fills up.

You don't need administrator access for either one, since both are accepted in any of the four settings files: user (`~/.claude/settings.json`), project (`.claude/settings.json`), local (`.claude/settings.local.json`), or the managed settings that an organization deploys.